**We're about to send objections based on a subpoena-triage memo. Am I right that the citations in it still need to be checked independently?**

That's right. The memo template of the subpoena-triage skill in Anthropic's claude-for-legal repository states that every rule reference, case, statute and regulation in the triage is AI-generated and unverified. It says to run a verification pass before relying on any cite, especially in objections, a motion to quash or correspondence with the issuing party. The check is for accuracy, good-law status and local variants, using a legal research tool: Westlaw, CourtListener, Trellis, Descrybe or your firm's platform. The template gives this warning: "Fabricated or misquoted citations in filed documents have resulted in sanctions."